**`/mnt/session/uploads` in Managed Agents**

`/mnt/session/uploads` is the location in a Managed Agents session's sandbox under which files uploaded with the Files API are mounted. They are mounted as session resources and are read-only. Mounting is one of two ways to supply an upload. The other is to refer to its `file_id` in an `image` or `document` block of a `user.message` event.